Coupler.io keeps data fresh on a schedule that the user creates, according to its listing in the Claude plugin marketplace on claude.com. The listing files this under the feature name "Always stay up to date." It links the scheduled refresh to a result in the chat: with the data kept current, Claude delivers on-demand reports and insights whenever the user needs them.